`metadata` is an optional parameter of `sampling/createMessage`, the Model Context Protocol (MCP) request in which a server asks the client to sample a large language model (LLM). Its type is `JSONObject`, and its contents are passed through to the LLM provider. The format of this metadata is provider-specific. Like the rest of sampling, it belongs to a feature deprecated as of protocol version 2026-07-28 (SEP-2577).

```ts
metadata?: JSONObject;
```